**Omitting `defer_loading` on purpose**

`defer_loading` is optional on a Claude API tool definition, and leaving it out has a defined effect: the tool loads into context immediately. In a setup that uses the tool search tool (Claude 4.5 and later models), the 3–5 most frequently used tools should be written without it. Claude can then call those tools directly, with no search beforehand. Tools marked `defer_loading: true` load only after Claude discovers them.